Amara runs analytics for a media team and wants Claude Opus 5.5 to hand back scores in a fixed shape through one function. She tried requiring that function in the request and got a 400 error.

Claude Opus 5.5, like Claude Sonnet 5.5 and Claude Fable 5.1, rejects forced `tool_choice`, meaning the `{"type": "tool"}` and `{"type": "any"}` values of the parameter that controls how Claude calls tools. Three alternatives exist on these models.

The first keeps `tool_choice: {"type": "auto"}`, which lets Claude decide, and adds an explicit instruction naming the tool, such as "Call print_sentiment_scores for this text." The second adds `"strict": true` to the tool definition, beside `name`, `description` and `input_schema`. The third uses structured outputs through `output_config.format`.

If forcing the call is essential, Claude Haiku 5.5 (`claude-haiku-5-5`) accepts it.